A complex computer use task that must succeed on the first attempt was matched with high thinking effort, though a system that supports retries may reach the same eventual success rate at medium. Workloads driven by throughput or cost were matched with low. For most use cases the default was medium, chosen for having the best accuracy-to-cost ratio. Anthropic gave these recommendations on May 13, 2026, in its computer and browser use best practices article, for Claude 4.6 models.